**Q: I figured a polished, neutral customer-service tone would be the safest default for replies drafted by the ticket-deflector skill in Anthropic's small-business plugin. Isn't that the goal?**

No. The skill's gotchas file treats that tone as a failure. It says the value of ticket-deflector is that responses sound like the business owner wrote them, and that a bland corporate draft gets rewritten from scratch, which wastes effort. Its example of a bad draft opens with "Dear Customer," goes on to "We apologize for any inconvenience and are committed to resolving your issue in a timely manner," asks the customer to allow 3–5 business days for processing, and signs off "Sincerely, Customer Support." The skill tells Claude to write in the owner's actual register instead.